**Update Service Account Workspace Member and archived service accounts**

The Update Service Account Workspace Member endpoint of the Claude API changes a service account's role in a workspace, but it will not do so for an archived service account. If the `service_account_id` in `POST /v1/organizations/workspaces/{workspace_id}/service_accounts/{service_account_id}` belongs to a service account that is archived, the request is rejected, because archived service accounts cannot be updated.